**Keeping plans for review**

Stakeholders can review a plan before approving execution once it is stored as a persistent Markdown file. The Python Claude Agent SDK chief of staff notebook (Claude Cookbook, September 2025) stores plans from `permission_mode="plan"` under `chief_of_staff_agent/plans` unless another `output_dir` is given. An existing folder is fine, since `mkdir(exist_ok=True)` creates it. Filenames follow `plan_%Y%m%d_%H%M%S.md`, and the caller gets back a `Path` from the function responsible, `save_plan_to_file`.

```python
def save_plan_to_file(
    plan_content: str,
    plan_source: str,
    model_name: str,
    prompt_summary: str,
    output_dir: str = "chief_of_staff_agent/plans",
    title: str = "Agent Plan: Engineering Restructure for AI Focus",
) -> Path:
```